# Questions about missing plugin events on the Activity Feed

These answers cover Claude Enterprise organizations that use the Plugins API and read the resulting events on the Compliance API Activity Feed.

**A new plugin appeared. Where is its `claude_plugin_created` event?**
That event covers plugins created by an upload, through the API or in claude.ai, or by an accepted request to publish. A plugin created by a Git synchronization emits only `claude_plugin_version_created`, the event for a stored version, and its actor is a `system_actor`.

**Does the feed show who listed or looked up plugins?**
No. The one read that is recorded is the download of a member-owned plugin's archive, as `claude_plugin_archive_accessed`, and a record of it is not guaranteed.

**A content scan ended. Why is there no event?**
`claude_plugin_security_scan_completed` requires `status: completed`, with any `assessment`. A scan that ends `errored` emits nothing. If you searched by version ID, note that the event's `plugin_version` is not one and matches no field of a plugin version.

**Many plugins changed their organization-wide installation setting at once. Where are the entries?**
Look for one `marketplace_updated` event. A change to a marketplace's default installation setting reaches every plugin that inherits the default and records no per-plugin events.

**A plugin vanished without `claude_plugin_deleted`. How?**
A Git synchronization may have removed it, its marketplace may have been deleted, or a member's account or the organization may have been deleted. None of these emits a per-plugin event, though a marketplace deletion emits one `marketplace_deleted`. The Plugins API shows a deletion only by leaving the plugin out of the next list, so re-list the full inventory periodically.